**We already have approval to access the data, so storing agent transcripts shouldn't need another sign-off. Correct?**

No. Anthropic's article "Don't let infrastructure slow down your agent build" says the observability platform, which stores the transcript of every agent run, needs approvals of its own. Transcripts contain whatever the agent read, so compliance will want to decide three things: where they are stored, who can open them, and how long they are kept. The review page where experts read transcripts shows those same records. For that reason it has to be hosted inside your network, with single sign-on and a deployment approval.